**Reviewing an organization's connector request blocks**

Reading the connector request blocks of an organization works at two levels. The collection, at GET /v1/organizations/connector_request_blocks, arrives as a `SyncPageCursor[BetaConnectorRequestBlock]`. A single block, picked out by its `directory_connector_id` at GET /v1/organizations/connector_request_blocks/{directory_connector_id}, arrives as a `BetaConnectorRequestBlock`. With Anthropic's Python SDK and its client object `client`, the first is `list(**params)` and the second is `retrieve(directory_connector_id, **params)`, both beta methods on `client.beta.organization.connector_request_blocks`.

```python
blocks = client.beta.organization.connector_request_blocks
all_blocks = blocks.list()
one_block = blocks.retrieve(directory_connector_id)
```